Before tightening access on its servers, a climbing-gym chain's developer is listing every place a secret is stored. The private link between Claude and the route-setting tools is a gap in the list.

That link is an MCP tunnel on Claude Platform (research preview). Its private keys and tunnel token need protection at rest under the organization's own secrets-management practices. Their location depends on the deployment:

- **Helm:** Kubernetes Secrets. Programmatic access produces one Secret named after the release. Without it, the operator creates `mcp-tunnel-token` and `mcp-tunnel-cert`.
- **Docker Compose:** private keys and certificates are in `data/`. The tunnel token is in `data/tunnel-token` with the programmatic flow, or in the shell environment with the manual flow.

On Compose, `config/` and `docker-compose.yaml` hold no secrets, so they stay off the list.